**Helper scripts and proxy variables**

`credentialHelper` scripts for plugin marketplaces in Claude Desktop on 3P receive the app proxy as `HTTPS_PROXY` and `HTTP_PROXY`, resolved for the marketplace's host. The app proxy comes from `egressProxyUrl` or `egressProxyPacUrl` if set, and otherwise from the OS settings. Other helpers are treated differently. `inferenceCredentialHelper`, `bootstrapHeadersHelper` and helper scripts in `managedMcpServers` entries have no proxy injected and run with the app's environment. If one of them needs a proxy, set it inside the script.